Plugin updates in Cowork come from the marketplace that each plugin was installed from, and Cowork checks there for them. An update could overwrite files that you changed yourself. If you've edited a plugin's files locally, Cowork detects the change and warns you before the update would overwrite it.